The k12-lesson-differentiation skill, in Anthropic's anthropics/k12-teacher-skills repository, sets a wording rule for its Word path, the route on which every document is delivered as a Word file. Claude is told that the only format word in its prose is "Word document". The render command also writes `.html` files, and the skill instructs Claude never to link to those files and never to name them.